A principal investigator opening a new direction in her lab wants to tell trainees what careful project choice is supposed to yield over a couple of years. In Anthropic's bio-research plugin, the scientific-problem-selection skill, which guides scientists through deciding what to work on, sets out four expected 2-year outcomes. The scientist should have published results or made strong progress. Dead-end projects should have been avoided. The person's career should be aligned with their goals. The last item is time well-spent. The long horizon fits an imbalance the skill describes: scientists typically spend days choosing a problem and years solving it, which limits impact, so the skill helps them invest more time in choosing wisely. For principal investigators it recommends Skills 1, 3, 4 and 6, covering ideation, impact, parameters and adversity, on an ongoing basis.